A moving company uses Claude Opus 5.6 on Azure for instant quotes on its website and for reprocessing old job notes. To keep the two from competing, the developer wrote a throttle that pauses the notes job by the clock.

Claude in Microsoft Foundry lets one model be deployed several times under different names, to manage separate configurations or rate limits. A deployment is a callable model instance, and the `model` parameter takes its name. With a second deployment called `my-claude-deployment` for the notes job, the Python SDK call becomes:

```python
import os
from anthropic import AnthropicFoundry

client = AnthropicFoundry(
    api_key=os.environ.get("ANTHROPIC_FOUNDRY_API_KEY"),
    resource="example-resource",
)

message = client.messages.create(
    model="my-claude-deployment",
    max_tokens=1024,
    messages=[{"role": "user", "content": "Tidy this note: 2BR, piano, 3rd floor."}],
)
```

Quotes keep using the original deployment's name. Names can't be changed after creation.